**Q: I'm new to testing Claude prompts and keep seeing "grader" and "LLM judge." I assumed they were two names for the same thing. Are they?**

No, grader is the broader term. In an eval, which is a test that models take, anything that grades an answer is called a grader, whether it is code, a model, or a person. An LLM judge is one kind of grader: a second model that checks an answer and decides whether it is right.

Claude Academy's Introduction to Evals course compares this to an exam. Code is the scoring machine that marks multiple-choice questions from the answer key, and the LLM judge is the teaching assistant who grades the essay question with a grading guide, called a rubric.